**MCP server command wasn’t read**

**MCP server command wasn’t read** appears when the Claude plugin directory holds a plugin for a reviewer because a local MCP server starts through a shell or through a package-manager script such as `npm run`. A local server should start by running a file in the plugin with plain arguments:

```bash
node ${CLAUDE_PLUGIN_ROOT}/server.js
```

`${CLAUDE_PLUGIN_ROOT}` is the variable that Claude Code sets to the plugin's installation directory.